IMeetingServiceEvent is a Zoom Windows Meeting SDK interface declared in `SDK/x64/h/meeting_service_interface.h`. The partner-built Zoom plugin's implementation guide lists 9 required methods: `onMeetingStatusChanged`, `onMeetingStatisticsWarningNotification`, `onMeetingParameterNotification`, `onSuspendParticipantsActivities`, `onAICompanionActiveChangeNotice`, `onMeetingTopicChanged`, `onMeetingFullToWatchLiveStream`, `onUserNetworkStatusChanged` and `onAppSignalPanelUpdated`. The first eight are cross-platform, while the ninth is Windows-only and must be implemented on Windows.